**Reviewing a teammate's PR: they send `tool_result` blocks back for every command Claude runs with code execution. Is that right?**

No, that loop can go. With the Claude API code execution tool, each command runs on the server, and the API feeds the output back to Claude inside the same request. Your application neither executes the code nor returns `tool_result` blocks for it.

Keep one case in mind during review. Client tools are tools your own application runs. If Claude calls one of them alongside code execution, the response contains the code execution call with no result yet. Your code then sends `tool_result` blocks for the client tools only, and the missing code execution result shows up in a later response. A request that offers only code execution needs no tool-handling loop.